**`.decode()` on header values in the `anthropic` Python SDK 1.x**

`.decode()` is the fix for a header value held as `bytes`. Version 1.x of the `anthropic` Python SDK, the client for the Claude API, raises an error when a request header value is a `bytes` object. Each such value has to become a string before it goes into `default_headers`, `extra_headers` or `with_options(default_headers=...)`.

```python
token = b"abc123"         # raises on 1.x when used as a header value
token = token.decode()    # str
```